A backend developer at a small logistics firm keeps shipment records in an AlloyDB for PostgreSQL database. She already works with Claude and wonders whether there is a ready-made add-on that would let her reach that database and its contents, or set up a new database when a project needs one.

The Claude plugin marketplace has an entry for this, a plugin named AlloyDB. Its listing describes the purpose in one line: "Create, connect, and interact with an AlloyDB for PostgreSQL database and data." Those three verbs match her needs: making a database, connecting to one, and working with the data it holds. The plugin is also marked "Anthropic verified."

To find it, she opens the plugin's page at https://claude.com/marketplace/plugins/alloydb, which is the marketplace listing for AlloyDB.